The Elastic plugin is a plugin for Claude listed in the Claude plugin marketplace on claude.com. According to its listing, it bundles three kinds of components for building with the Elastic stack: skills, MCP servers and a telemetry mod. Its skills cover Elastic Cloud onboarding and provisioning, Elasticsearch anomaly detection, cluster health and ES|QL queries, and its two MCP servers are named Elastic and Elastic Docs.